Marek maintains a custom review agent for his team and wants to choose how long that one agent's cached prompt is kept, without setting a value for every subagent. Since Claude Code 2.1.248 he can do this in the agent's frontmatter, the block of settings at the top of the agent's definition. The field is `experimental.cacheTtl`, and it accepts two values, `"5m"` or `"1h"`. It sets a per-agent prompt cache TTL, meaning the time to live of that agent's prompt cache.

One condition decides whether the field matters. Claude Code uses `experimental.cacheTtl` when no subagent TTL setting is configured. If Marek writes `"1h"` in the frontmatter and sees no difference, he should check whether a subagent TTL setting already exists in his configuration.